**Top-of-file table of contents for Agent Skill references**

A top-of-file table of contents is recommended for every Agent Skill reference file longer than 100 lines. A reference file is a supporting document that `SKILL.md`, the Skill's main file, links to and that Claude loads as needed. Because Claude may preview a file with a partial read, the list has to come first: the opening lines then describe the full scope of the content. With that overview, Claude can read the complete file or jump to a specific section.